Priya teaches pottery and has a small booking app for her classes that runs only on her laptop. She wants her students to reach it from their phones, and she needs somewhere to keep the bookings and the photos of finished pieces.

Ample Computer, a plugin listed in the Claude marketplace at claude.com/marketplace/plugins/ample-computer, covers that ground. Its listing describes it as website and app hosting that Claude runs for the user. It deploys websites, web apps and APIs, publishes them online with a live URL, and adds databases, file storage and servers. For Priya, the live URL is the address her students would open, a database could hold the bookings, and file storage could hold the photos. The listing page has an "Add to Claude" link for getting started.